Because the rulebook of translation decisions already carries the instructions by the time bulk translation begins, the prompt that launches that work can be brief on purpose. The compiler also stays idle during this phase and grades the whole result in the next step, unless a cheap typecheck has folded the compile step (Step 4) into the translation loop. That brief prompt is `prompts/04` in the Claude Code Migration Kit, and the phase it launches is Step 3, named "Translate everything."